**Troubleshooting disappointing AI work with the AI Fluency Framework**

The Claude Academy course "AI Fluency: Framework and Foundations" cautions that AI systems are powerful but are not magical solutions. They are only as useful and safe as people enable them to be through thoughtful engagement. When collaboration goes badly, the competencies of the AI Fluency Framework give a person specific places to examine that engagement. Three of its four competencies appear below.

**Symptom: the AI's response has little to do with what you had in mind.**
Look at Description, the competency of communicating effectively with AI. Description bridges your intentions and the AI's capabilities through clear communication. Check whether the request actually stated what you wanted, and restate it more clearly if it did not.

**Symptom: a flawed output went into your work unnoticed.**
Look at Discernment, the competency of evaluating AI outputs and behaviors. It requires critical and thoughtful review of what the system returns, which is how a person works within the system's constraints. Accepting a result unread skips this competency.

**Symptom: nobody can say who answers for the AI-assisted work, or how AI was involved.**
Look at Diligence, the competency of ensuring responsible AI collaboration. Accountability, transparency, and responsibility in AI work all fall under it.

**Symptom: you expected the AI to solve the problem with little involvement from you.**
Here the expectation itself is the fault. The course ties both the usefulness and the safety of an AI system to how thoughtfully people engage with it, so minimal engagement limits both.